Project tags and the Usage and Cost Analytics API serve different kinds of organization. Project tags, a beta feature, are labels on claude.ai projects, and they classify usage and cost for Claude Enterprise organizations. A Claude Console organization doesn't use them for its cost breakdown. It divides cost by workspace instead, through the Usage and Cost Analytics API. Check the organization type before choosing between the two.